**Do I need `view="full"` to read one memory?**

*I learned that listing a Managed Agents memory store hides the text unless I request the full view. I figure fetching a single memory works the same way, so I should pass it there too, right?*

It isn't required. The `retrieve` method defaults to `view="full"`, so the content comes back already; `view` matters mainly on list endpoints. For a Claude Managed Agents memory store (public beta), reading one memory in the Python SDK takes the memory's ID first and the store ID as a keyword:

```python
mem = client.beta.memory_stores.memories.retrieve(memory_id, memory_store_id=store.id)
print(mem.content)
```

The text of the memory is in `mem.content`. Listing is the call whose default, `"basic"`, gives metadata only.